**Narrowing Zoom Contact Center recordings to one queue or engagement**

When only a single queue's recordings matter, the Zoom Contact Center API offers `/contact_center/queues/{queueId}/recordings`: GET lists them as `listQueueRecordings`, and DELETE removes them as `deleteQueueRecordings`. For a single engagement the path is `/contact_center/engagements/{engagementId}/recordings`, where GET is `listEngagementRecordings` and DELETE is `deleteEngagementRecordings`. The Zoom plugin's Contact Center reference files the queue pair under the Queues tag and the engagement pair under Recordings.